**Q: We built our own Claude Enterprise MCP tunnel images to work with our forward proxy. How do I make the Helm chart deploy them?**

Set `repository` and `digest` for each image that you built, using the `gateway` and `tunnel` keys already in `values.yaml`. The `tunnel-gateway` image, which is the stack's proxy, is configured under `gateway.image`. The `tunnel-client` image is configured under `tunnel.client.image`.

Next, name a pull Secret under `imagePullSecrets`, and make sure that Secret exists before you deploy. Finally, when you render the chart, inspect the image references and confirm that they carry your digests. If you built no images for the forward proxy, this step doesn't apply.